**I hand-wrote my first `marketplace.json` for Claude Code plugins. How would I find out if I made a typo or left out something mandatory?**

Run `claude plugin validate` in your shell on the marketplace directory, the one holding `.claude-plugin/marketplace.json`:

```bash
claude plugin validate ./my-marketplace
```

If the file isn't valid JSON, the command reports `json: Invalid JSON syntax: <reason>`, with the reason filled in. If a required field is missing, you get a message that names the field, such as `owner: Invalid input`. The file requires a `name`, an `owner`, and a `plugins` array, so check those three first. Rerun the command after every edit to the file. Validation doesn't catch every problem, so install a plugin from the marketplace locally before you share it.